More than 90 days of remaining validity, and an active status, are the conditions for reverting a Claude Enterprise MCP tunnel to the old certificate authority (CA) you supplied. Nobody should revoke the new CA until the reversal is complete, and the old one must not be revoked. Docker Compose installs repeat issuing and checking with the old files and copy the result to every added host. Helm installs point `certificates.caSecret` at the old Secret, run setup again and verify with the old `ca.crt`. The last tasks are revoking the unused certificate and, on Helm, removing the new Secret.